Who changed a Security posture attestation, and when? If a person did it, the `org_security_control_attestation_updated` activity in the Activity Feed of Anthropic's Compliance API identifies them with fields such as `email_address`, `user_id`, `ip_address`, and `user_agent`, and `created_at` gives the moment of the change. That actor type is `user_actor`. If the change was automatic, as when an attestation ends with the action `lapsed`, `created_at` shows only when the change got recorded, possibly some time afterward. The actor in that case is a `system_actor`.